**Finding which chain is out of sync after a Major discrepancy**

To trace a Major discrepancy, meaning a gap above 10% between TRES Finance and DeBank, the suggested move is to look at that particular asset across its platforms in TRES and see which chain has fallen out of sync. Rebuilding the whole report with fresh data is also possible at any time. Both suggestions apply after the report renders and come from tres-asset-balance-validation, a skill in the TRES Finance plugin for Claude Code.